A chart saved as a PNG needs a file ID before Claude Messages API requests can point to it as a stored file. In Python, three values produce that ID: the filename, the file opened in binary mode, and the content type. They go into one tuple, which is the form a PDF also uses, with `"application/pdf"` as its type. The method that accepts the tuple is `client.files.upload`, part of the Claude Files API (SDK 0.124.0 or later, not available on Amazon Bedrock or Google Vertex AI).

```python
import anthropic

client = anthropic.Anthropic()

chart = client.files.upload(
    file=("chart.png", open("chart.png", "rb"), "image/png"),
)
file_id = chart.id
```